Tomás works in VS Code connected to a remote server over SSH. He needs to sign in to an MCP server from the Claude Code panel, and he would also like to sign in with his Console account without a new API key being made.

Claude Code 2.1.325 added both to the VS Code extension. When signing in to an MCP server from the panel in SSH, WSL and container windows, there is now a field to paste the redirect URL. There is also a Console sign-in that creates no API key.

The release's third addition is prompt suggestions, shown wherever the terminal shows them. Tab accepts the suggested next prompt. To turn them off, he puts this in Claude Code's settings.json:

```json
{
  "promptSuggestionEnabled": false
}
```